A marketing operations director, skeptical that a language model does more than draft ad copy, asks what one actually handles inside an automated ad platform. At Advolve, a company that uses Claude as its platform's central orchestrator, Claude's reasoning supports five kinds of work. It helps automate workflows end to end across advertising platforms. It supports real-time validation of data and checks on process integrity. It takes part in allocating and optimizing budgets dynamically. It helps generate content and deploy it on multiple platforms. Finally, it supports the complex decisions involved in managing campaigns. Content generation is one item of the five, alongside automation, data checks, budgeting and campaign decisions.